Mapping patent claim limitations to a product or a reference requires both sides of the comparison and whatever already fixes the meaning of the claim terms. Claude is therefore told to gather the accused-product material or prior art reference, the patent with its asserted claims and specification, the prosecution history where available, and any stipulated constructions or Markman order, meaning a court's claim-construction ruling. Anthropic's claude-for-legal repository sets out this list for patent charts in its `/claim-chart` skill.